**Models on which the preserved-thinking check is on by default**

The preserved-thinking check requires each replayed `thinking` block to match the system prompt, tools and earlier messages that produced it. It is enforced by default on the 5.6 models, Claude Fable 5.2 and Claude Mythos 5.2, and on Claude Mythos 5.1 when served through the Claude API, Vertex or Foundry. There, a mismatching request that sends only the check's header still receives a 400. Outside that group, leaving the `drop_block`/`error` field unset can produce a response with no dropped blocks and no 400.